# Design Note: Research Before Execution in Claude Code's Plan Mode

Plan Mode divides a coding task in Claude Code into two stages: investigating what you asked for, and then carrying it out. It is reached with Shift + Tab, and the status bar shows "plan mode on" while it is active.

## What Claude does while planning

Starting from your prompt, Claude reads files and runs shell commands. It uses them to analyze the codebase and to research the implementation you suggested. Plan Mode is therefore not passive, since commands do run. The boundary it keeps is that your source files are not edited.

## Work that benefits from the split

Three kinds of task are a good fit:

- **Complex changes**, where the approach deserves planning before any code is touched.
- **A safe code review**, where Claude examines the code and the source files stay as they are.
- **Multi-step implementations toward a feature**, a common kind of request and the case where Plan Mode excels.

In each, Claude works out the details of what you want to achieve before it executes on any code.

## Your part at the handoff

The plan comes to you for review before you accept it. One concrete test is whether it names the files you expected. If it does not, tell Claude what it missed and read the new plan.

To practice this, open a project you know well, run `claude`, turn on Plan Mode, and ask for one small change you would make anyway. Then apply the file check to the plan Claude returns before you accept it.